A study that combines many tools can be packaged for reuse: several literature searches run in parallel, their results are consolidated into a reproducible report, and the whole workflow is returned as a composed tool with clear inputs and outputs. Proteomics is another case, with a design that begins at protein identification from mass spectrometry data and ends at functional analysis and pathway mapping, using UniProt, PRIDE and KEGG tools. A researcher can request both from Claude through the ToolUniverse extension for the Claude Desktop App.